**A personal connector does not carry over to the channel**

Tomás, a finance lead, has set up several connectors in his own claude.ai account. He mentions `@Claude` in his department's channel, asks about a revenue table in BigQuery, and assumes that the tools linked to his account will be used there too. He is mixing up two things.

The BigQuery connector in Claude Tag, the product that answers `@Claude` mentions in channels, is separate from members' personal claude.ai connectors. It calls BigQuery's HTTP API, and Claude connects with its own credential, a GCP service-account key, instead of a person's. For Tomás's channel to reach the warehouse, an admin adds BigQuery under **Organization settings > Claude Tag > Claude's connectors**, and the connector has to be on in that channel.